In a screenwriting app, Claude stores each revised scene by calling a save tool with the whole scene as an argument. The tool answers with one word. The developer enabled automatic clearing of old tool output and sees little space freed, since the bulk sits in what Claude sent rather than in what came back.

That is the default behavior of tool result clearing (`clear_tool_uses_20250919`): only tool results are cleared, and the tool calls stay. The strategy has an option for this case. Setting `clear_tool_inputs` to `true` makes the Claude API clear the tool calls, meaning the tool use parameters, together with the results. The long scene texts passed as arguments can then be cleared as well.

The strategy belongs to context editing, which is in beta, so requests need the header `context-management-2025-06-27`.